**Q: Fresh clone, nothing pip-installed. Am I right that m5-onboard can already list serial ports without me installing pyserial?**

Yes. The m5-onboard skill in Anthropic's cwc-makers plugin vendors a pinned pyserial 3.5 under `onboard/scripts/vendor/`, meaning a copy of the library ships in the tree. It is BSD-3-Clause licensed, about 500 KB, pure Python, and the same tree on macOS, Linux and Windows.

Every script that imports `serial` calls `vendor_path.ensure_on_syspath()` before its first third-party import. That call prepends `scripts/vendor/` to `sys.path`, so the vendored copy resolves whatever version you have installed system-wide. Port enumeration and REPL I/O therefore work on a fresh clone with no pip step. The `esptool` package is different: it is not vendored and comes from pip.